**Forum thread: previewing a subagent from a terminal, then from Go (Claude Managed Agents)**

**Question.** My Claude Managed Agents (beta) session delegates drafting to a subagent on its own thread. I added `event_deltas[]=agent.message` to the session stream URL to get live previews, the text fragments sent during generation. My shell trips on the brackets, and when the request does go through I see fragments only from the main agent. The final client will be in Go.

**Accepted answer.** There are two separate problems here.

The shell reads unquoted `[]` as a glob pattern. Quote the whole URL, or write the parameter name as `event_deltas%5B%5D`.

The missing fragments come from thread scoping. `GET /v1/sessions/{id}/events/stream` previews the primary thread and nothing else, and a child thread's previews are never cross-posted there. The drafting subagent's text appears on its own stream, which accepts the same parameter:

```
GET /v1/sessions/{sid}/threads/{tid}/stream?event_deltas%5B%5D=agent.message
```

If you don't know the thread ID, list the threads with `GET /v1/sessions/{sid}/threads`. Open the stream early, because a connection opened after a model request has started gets no deltas for that in-flight event.

For the Go client, you don't have to write the bookkeeping. The Go SDK, like the Python and TypeScript SDKs, ships an accumulator helper that gathers the fragments and replaces them with the complete buffered `agent.message` when it arrives. With any other SDK you would implement that pattern yourself on the generated event types. Since you will hold two connections, one to the session stream and one to the subagent's thread, create two accumulator instances and don't share one between them.